Status and type cannot tell an oversized local transcript page apart from, say, an invalid `limit` value in the Claude Compliance API, because both arrive as a 400 with `invalid_request_error`. A substring match on the message is fragile too, as the wording may change. The distinguishing value sits in `error.details.error_code` and reads `transcript_page_read_limit_exceeded`. This check belongs in the code that calls `GET /v1/compliance/apps/sessions/local/{session_id}/messages`, the transcript endpoint for sessions run on users' machines; no other endpoint, including the remote session messages endpoint, produces this error.